**Following a hook as it runs (TypeScript Agent SDK)**

An app can show when a hook starts and what it prints along the way by reading two system messages. The first, subtype `"hook_started"`, identifies the hook with `hook_id`, `hook_name` and `hook_event`. The second, subtype `"hook_progress"`, repeats those three fields and adds `stdout`, `stderr` and `output`. In the TypeScript Agent SDK they're typed `SDKHookStartedMessage` and `SDKHookProgressMessage`.

```typescript
import { query } from "@anthropic-ai/claude-agent-sdk";

for await (const message of query({ prompt: "Hello" })) {
  if (message.type !== "system") continue;
  if (message.subtype === "hook_started") console.log(message.hook_name);
  if (message.subtype === "hook_progress") console.log(message.stdout);
}
```